The agent map in the Claude Code VS Code extension shows which agent a subagent branches from, and it explains a missing **Run in background** action. By default in VS Code, most subagents don't show that action. If a subagent that lacks it branches from the main agent, it started in the background. Claude isn't waiting for it, so you can keep working as you are.